Once every tool from an MCP server has been converted with `mcp.NewBetaTool` and appended to a slice declared as `var tools []anthropic.BetaTool`, the remaining step in Go is to start the automatic tool loop against the Claude API. The slice goes in first, followed by the runner's parameters, which wrap the message request `params`. The constructor for this beta runner is `NewToolRunner`:

```go
runner := client.Beta.Messages.NewToolRunner(tools, anthropic.BetaToolRunnerParams{BetaMessageNewParams: params, MaxIterations: 5})
```